Entries in `builtinBrowserClientCertificateHosts`, the Claude Desktop on 3P (third-party deployment) key that lists sites given a client certificate in the built-in browser and preview panes, follow the `allowedEgressHosts` format. An entry can be `host`, `host:port`, or `*.example.com`, which covers subdomains only. IPv6 addresses go in brackets, a single-label name is matched exactly, and a bare `*` admits every site. If a TLS-inspecting proxy requests the certificate in a site's place, list the site and not the proxy. Only machine-wide device management can set this key. These are valid entries:

```
*.example.com
[2001:db8::5]
intranet
```